The breakdown-diagnosis skill in Anthropic's Claude for Manufacturing plugin is designed for read-only access to a CMMS, the plant's maintenance system holding assets, maintenance history and PM plans. It does not assume that a CMMS connector has write scope, so it treats write access as an upgrade rather than an assumption. Limble is the skill's worked example of such a connector, and the skill notes that Limble's write scope is not confirmed in Limble's public setup guide.